A designer helping a finance team make internal slides wants their colors to mean what they mean on the reconciliation screen the team uses every day. That screen is the dashboard of the tres-recon-gaps skill in the TRES Finance plugin for Claude Code, and its accent colors are semantic: each one is tied to a meaning.

Blue `#4f8ef7` marks a positive gap or INFLOW, and red `#f7614f` marks a negative gap or OUTFLOW. Purple `#9d7fea` belongs to auto-fill actions, matching the purple outline of the "⟳ Auto-fill" button. Amber `#f5a623` is the pending warning, as on the badge in the Pending txs column. Green `#3ecf8e` is used for success toasts. The designer can copy these five hex values into the slide palette.